The legal-builder-hub cold-start-interview skill, in the anthropics/claude-for-legal repository, leaves the final choice of starter pack to the user. After mapping the practice profile to registry skills, it tells Claude to show the SKILL.md description of each recommended skill and let the user pick. The wording of its rule on installation is: "don't install anything without a yes."